`RequestOptions::with(streamingTransporter: ...)` gives the Anthropic PHP SDK a custom HTTP client to use for streamed Claude API responses. The example builds a Guzzle client with `'stream' => true` and passes the options to the `Client` constructor through `requestOptions`. It imports `Anthropic\RequestOptions` and aliases `GuzzleHttp\Client` as `GuzzleClient`.

```php
use Anthropic\RequestOptions;
use GuzzleHttp\Client as GuzzleClient;

$myStreamingClient = new GuzzleClient(['stream' => true]);
$client = new Client(
    requestOptions: RequestOptions::with(streamingTransporter: $myStreamingClient),
);
```